# Worked example: clearing `Google Cloud authentication failed` in Claude Code

Priya runs Claude Code against Claude Models on Google Cloud (Anthropic managed), the Anthropic-run Claude API reached through her team's Google Cloud project, `my-project-id`. A prompt fails with `Google Cloud authentication failed`.

**Credentials first.** This error starts with the same fix as `Google Cloud credentials expired or invalid`: create Application Default Credentials again. Priya signs in with a Google account, so she runs:

```bash
gcloud auth application-default login
```

A service account key file would have called for a new key instead. The error persists, so she moves on to four further checks.

**Project.** She runs `/status` and reads the `GCP project` line, which names a different project. A wrong project and a missing line have the same remedy: she sets `ANTHROPIC_GOOGLE_CLOUD_PROJECT` to `my-project-id` and restarts Claude Code.

**Workspace.** The `Workspace ID` line in `/status` shows her own workspace ID. If it had shown another, she would set `ANTHROPIC_GOOGLE_CLOUD_WORKSPACE_ID` and restart.

**IAM role.** The Google account or service account that runs Claude Code needs `roles/claude.user` or `roles/claude.admin` on the project in the `GCP project` line. Priya's account holds neither role on `my-project-id`, so she asks a project admin to grant `roles/claude.user`.

**Service.** The admin also confirms that `claude.googleapis.com` is enabled on that project. Had it been off, the admin could have enabled it.

With the role granted, Priya sends a test prompt and gets a reply.